**Q: I'm new to the Zoom Meeting SDK on Windows and got code 6603. The name just says the error is unknown, which doesn't help much. Is there any real meaning behind it?**

There is. Code 6603 carries the name `RESULT_UNKNOWN_ERROR`, but the Windows Meeting SDK troubleshooting guide in the partner-built Zoom plugin (anthropics/knowledge-work-plugins) gives it a specific description: the account is blocking your Meeting SDK application.

The guide, written for SDK v6.7.2.26830, places 6603 in its table of OBF/anonymous join error codes, which accompanies the 2026 enforcement of token rules for joining meetings. Its neighbors in that table are 503 and 504, which concern missing OBF or ZAK tokens. Code 6603 differs in that it describes a block by the account.